**A "disabled" message on older Claude Code that may mean "not loaded"**

On a Claude Code version earlier than v2.1.281, seeing `Remote Control is disabled by your organization's policy` did not always mean a policy blocked phone or browser access to your local session. The same text appeared when the policy fetch failed and no copy was stored locally, for example after starting offline. From v2.1.281 on, that situation has its own message: "Couldn't verify your organization's policy for remote control".